**Q: To keep history tidy, I delete the previous `role: "system"` message and insert a fresh copy each turn, sometimes with better wording. Is that good practice with Claude?**

It works against you on Claude API models with preserved thinking, such as Claude Fable 5.2 or Claude Haiku 5.5. Once a mid-conversation system message is in the history, removing it or changing its wording invalidates the thinking that follows it. The request can then fail the prefix check with a 400 error.

Add a system message only at the moment something has actually changed, for example when a mode switches. After that, keep it where it is, word for word, for the remainder of the conversation. Turns where nothing has changed need no new system message.